**Chat sharing in GitLab's use of Claude**

Chat sharing, the ability to share a specific Claude chat with colleagues, fostered a collaborative environment around AI use at GitLab, according to Anthropic's Claude Enterprise case study. GitLab's Taylor McCaslin described the practice: "There's a variety of people sharing links to chats to show the cool things they've done. The collaboration aspect is very powerful."